Two requests were pending on the screen of a print shop's production manager: reorder cardstock, then reschedule a banner job. She approved the second and left the first for after lunch. The banner job moved right away, and the developer, who had assumed requests ran strictly in line, filed it as a bug.

That behavior is expected in a Claude Managed Agents (beta) session with async tools. A tool call that you allow can start while an earlier call still waits for confirmation. Waiting calls are those whose tool-use event has `evaluated_permission` set to `"ask"`, and each one is answered with its own `user.tool_confirmation` event carrying that event's ID in `tool_use_id`. An unanswered earlier call does not necessarily hold back a later one. If the shop needs the cardstock decision settled first, its application should send the banner job's `"allow"` only afterward.